A colleague at a wedding-planning agency pastes a conversation ID into a ticket and asks for its text for a template library. The lookup fails, and the developer can't tell whether the ID was mangled in the paste or the conversation is out of reach.

The Claude Compliance API answered 404 `Chat conversation not found: 'claude_chat_...'`. To diagnose it, confirm the ID in the Activity Feed, `GET /v1/compliance/activities`. Pass `claude_chat_created` or `claude_chat_viewed` to its `activity_types[]` filter and look for a recent activity with that chat ID.

When a recent activity exists and the read still fails, two explanations remain. The chat was hard-deleted, either through the Compliance API or by retention-policy expiry, or it belongs to an organization outside the key's scope. A user's own deletion in claude.ai isn't the cause, since such chats remain readable with `deleted_at` populated.